The algorithm allowlist for Claude Platform OAuth (beta) client assertions, the identity provider JWTs that authenticate apps, is identical to the one in the Workload Identity Federation (WIF) reference. It has three families of three:

- `RS256`, `RS384`, `RS512`
- `ES256`, `ES384`, `ES512`
- `PS256`, `PS384`, `PS512`

`auth.claude.com` rejects anything outside these nine. That rejection explicitly covers `none` and the HMAC algorithms, which are `HS256`, `HS384` and `HS512`.